# How Claude handles a day record in morning-plant-pulse

In the morning-plant-pulse skill of Anthropic's Claude for Manufacturing plugin, the compute engine `pulse_compute.py` writes `day_records.json`. The skill gives Claude a short procedure for it.

**1. Find the day's record.** The file has a record for each production day covered by the exports. Keys take the form `<site>_<YYYY-MM-DD>`, and each record has all the fields of `shared/contracts/pulse-day-record.md`. The requested day is the one with `backfilled: false`. The others make up the first-run back-fill.

**2. Make the one permitted addition.** Where Claude traced commitment impact (the `commitment_impact` value, traced through `sales_order`), it adds that to the day's `exceptions`. Nothing else in the record is changed.

**3. Store the records as they are.**

**4. Describe the storage state truthfully.** A record is *computed, not stored* until a `set` has returned in the current run. On a run that could not publish, Claude is told never to write that a day "is stored" or "was saved".

**5. Report it at the right length.** An ordinary reply gives the day's record a single line with four items: the key, `data_complete`, the gap, and whether it is stored.

**6. Use a table where the page is shown.** On the Operations page, and in a reply that prints the page in full, the record appears as the field and value table that `shared/replies.md` asks for. Values are plain, as in this row:

```
data_complete | false
```

A YAML or JSON block is never used for this display.